`ShadingType.CLEAR` is the shading type that `docx-js.md`, the docx skill tutorial in the resume-generator demo of anthropics/claude-agent-sdk-demos, says always to use when shading table cells with the `docx` JavaScript library. The stated reason is to prevent black backgrounds in Word. It goes in a cell's `shading` option next to the fill color:

```javascript
new TableCell({
  width: { size: 4680, type: WidthType.DXA },
  shading: { fill: "D5E8F0", type: ShadingType.CLEAR },
  children: [new Paragraph({ children: [new TextRun("Header")] })]
})
```